A university's course-advising product runs many agents that consult one shared set of notes on degree requirements. The notes keep multiplying, and because every agent is allowed to write, the developer can't tell which one is adding them.

The fix lies in how the memory store is attached. In Claude Managed Agents, a memory store (beta) keeps information across sessions, and a session that only reads shared reference material doesn't need `read_write` access to it. The advising sessions can attach the requirements store as `read_only`, while `read_write` goes only to sessions that actually add memories, such as the one that records curriculum changes.

With fewer writers, the source of a store's growth is easier to track. That matters because each store is capped at 10,000 memories, and writes of new memories fail once the cap is reached.